**Uncommitted changes or a different login when pulling in a cloud session**

Local edits that haven't been committed need handling before a Claude Code cloud session can be continued in your terminal. You can commit them ahead of time, or you can stash them at the point where you are prompted. Your login matters too, since the CLI has to be signed in to the very claude.ai account behind the cloud session. Both conditions are requirements of Teleport, the feature started with `claude --teleport`.